**I'm new to tool use with the Claude API. Once my Python code has run the tool, how do I get the output back to Claude?**

It takes three steps in a manual Messages API loop. Append Claude's own turn to the conversation first, since it holds the `tool_use` blocks (Claude's requests to call a tool). Next, build one `tool_result` block per call, setting `tool_use_id` to that call's `block.id`. Finally, append all the results together in a single user message.

```python
tool_calls = [block for block in response.content if block.type == "tool_use"]
messages.append({"role": "assistant", "content": response.content})
tool_results = []
for block in tool_calls:
    result = ...  # your tool's output for this call
    tool_results.append(
        {"type": "tool_result", "tool_use_id": block.id, "content": result}
    )
messages.append({"role": "user", "content": tool_results})
```

Then call `client.messages.create` again. In the Claude Cookbook's zoom-tool loop, `result` is a list of text or image blocks.